The Accelatron was a 48-hour company event that the healthcare company League held in March during its move to Claude. "It was not a hackathon," said Dan Galperin, League's CTO and co-founder. Teams were told to go into their backlogs, take real problems and try to reach production within the 48 hours. According to Anthropic's case study on League, teams shipped real fixes and features that week, and the event set that speed as the new normal.